**Where exactly does Anthropic's "reply to the user" text go in a wait answer? Show me a complete string, please.**

It goes at the end of `content`, after one space. With async tools on Claude's Messages API, Anthropic recommends it when you stop holding Claude's `wait` call because the user sent a message, and an async call stays running. This answer follows a 45-second hold with no late result:

```json
{
  "type": "tool_result",
  "tool_use_id": "toolu_02",
  "content": "No news. The wait ended after 45 seconds. If a message from the user follows that you have not answered and it needs a tool call, make that call now. Otherwise write your reply in a response with no call, even if you can only say that the work is still running. Do not call wait in that response."
}
```

The user's own text goes last in the same message, after any late results.